Designing a table to log every reply her tutoring app receives from Claude, Fatima plans a fixed-width column for the reply's identifier and a pattern check based on the few examples she has seen.

That design is fragile. The beta Claude Messages API (`POST /v1/messages`) returns a `BetaMessage` object whose `id` is a unique object identifier, and the format and length of these IDs may change over time. Fatima should store `id` as a variable-length string and drop the pattern check, since a later ID may not match the width or layout she measured.

To confirm what kind of object she received, she can read the `type` field. For Messages it is always `"message"`:

```json
{"type": "message"}
```